ga4-traffic-drop-diagnosis is a skill in the Google Analytics Skills by PaidSync.ai plugin for Claude. It finds why sessions, users or key events dropped in Google Analytics 4 (GA4). The skill works out whether the drop is real or caused by broken tracking, identifies the exact day it started, and shows which channels, devices, countries and landing pages carry it. Consent and tag changes are also among the things it examines.